Reaching Managed Agents sessions from claude.ai takes a different transport than reaching them from Claude Desktop or Claude Code. In the TypeScript MCP server quickstart for Claude Managed Agents (anthropics/claude-quickstarts), a claude.ai custom connector is served over Streamable HTTP by `src/server-http.ts`, while the Desktop and Code clients connect over stdio through `src/server.ts`. The project keeps a single tool set and shares it across those two files.